In a landscape design program, an agent has two jobs: move a tree symbol across the lawn, and trace a garden path that bends around a pond with the button held down throughout.

The Claude API's computer use toolset, `computer_toolset_20260801`, supported on Claude Opus 5.5, offers a way to drag for each. The tree needs one call to `left_click_drag`, which presses at `start_coordinate`, drags to `coordinate` and releases. Modifier keys can be added in the optional `text` input.

```json
{
  "type": "tool_use",
  "id": "toolu_01Ed6j9VnA3yPw5rB8cQ2gSe",
  "name": "left_click_drag",
  "toolset_name": "computer",
  "input": { "start_coordinate": [200, 300], "coordinate": [600, 300] }
}
```

The bending path has more than a start and an end. For drags that `left_click_drag` can't express, `left_mouse_down` presses the left button and `left_mouse_up` releases it. Both take `{}` and act at the current cursor position, so `mouse_move` positions the cursor first.